**We rely on individual givers more than foundations. Has Kindora tried anything beyond grant prospecting?**

It has run a pilot. Anthropic's case study reports that in March, Kindora piloted an individual donor engagement feature with Outdoorithm Collective, the nonprofit that Kindora co-founder Justin Steele also co-founded. The tool assessed whom in the founders' network to target, and Claude generated the campaign outreach. The campaign raised $101,000 in a single month. The case study presents the pilot as Steele starting to use the platform to expand beyond grant prospecting, which is the work of finding funders worth approaching.